Business Associate Agreements, abbreviated BAA, are covered for Anthropic's commercial customers in the Claude Help Center's "Privacy and legal" collection. The article is titled "Business Associate Agreements (BAA) for Commercial Customers". Two related titles appear in the collection as distinct articles: "Covered Models" is one, and "Covered Models under a Business Associate Agreement (BAA)" is the other.